`/message-sweep` is a skill that a Claude Cowork user creates from their own sweep of unread Slack, Teams and Gmail messages. The user first tells Claude their rules, such as which channels to include and which messages to skip, and then sends:

```
Make what we've done in this task so far into a skill called /message-sweep.
```

The user should then review the skill and save it if Claude hasn't already done so. From that point the task runs with the user's standards.